**A missing to-do list or unexpected auto mode on Bedrock**

Two side effects followed the move to Sonnet 5.6 on AWS in Claude Code 2.1.354. The to-do list turns off, because `sonnet` and `opusplan` switched to Sonnet 5.6 from 4.5 in most Amazon Bedrock regions and from 4.6 on Claude Platform on AWS; `CLAUDE_CODE_ENABLE_TODO_TOOLS=1` retains the list. Separately, a terminal or VS Code session that was moved to Sonnet 5.6 on Bedrock begins in auto mode when no mode has been chosen. Preventing this takes the `disableAutoMode` setting with the value `"disable"`.